Tide tables and forecast feeds swell the requests of a sailing-charter planner on Claude Fable 5.1. The developer wants smaller requests while Claude's earlier reasoning stays usable. Cutting old results on the client works against that: preserved thinking on the Claude API checks that the history before each replayed thinking block is unchanged, and a shortened `tool_result` fails as `tool_results_rewritten`.

There are three safe levers. First, cap the output before Claude ever sees it, as in this Python line:

```python
forecast_text = forecast_text[:4000]  # before the first send, never afterwards
```

Second, have the server clear old results through context editing with `clear_tool_uses_20250919`, which needs the beta `context-management-2025-06-27`. Third, a client-side prune is allowed, but solely at a declared boundary and solely as a pure function of the growing history.